The initiating-coverage skill in Anthropic's financial-services GitHub repository does not support running all five of its equity research tasks automatically in sequence. Every task must be explicitly requested and verified. The skill gives four reasons for this: quality control at each stage, the ability to review outputs before proceeding, flexibility to pause and resume the workflow, and clear verification of prerequisites.